# Reference table: tokens, thinking and request metadata in the Anthropic Python SDK

Developers who track token use or inspect responses can use this table to find when the Anthropic Python SDK added each related feature. "Beta" reflects the feature's status in the release that added it.

| Feature | Version | Date | Marked beta |
|---|---|---|---|
| Token budgets | 0.96.0 | 2026-04-16 | no label |
| Cache diagnostics | 0.102.0 | 2026-05-13 | yes |
| thinking-token-count | 0.104.0 | 2026-05-21 | yes |
| `usage.output_tokens_details` | 0.105.0 | 2026-05-28 | no label |
| `system.message` streaming events | 0.112.0 | 2026-06-24 | no label |
| Workspace ID header helpers | 0.123.0 | 2026-08-18 | no label |
| `updates` thinking display mode | 1.1.0 | 2026-08-26 | yes |

**Two thinking features, two purposes.** The thinking-token-count beta supplies estimated tokens in thinking block deltas while a response streams. The numbers are estimates. The `updates` value is a display mode for thinking and arrived three months later.

**Companion additions.** Version 0.96.0 also added `user_profiles`. Mid-conversation system blocks and custom file size caps shipped in 0.105.0 with the `output_tokens_details` usage field. Version 1.1.0 added support for Organization API endpoints and supplied `anthropic-beta` values that the SDK had lacked.

**Workspace ID.** The helpers from 0.123.0 read the ID out of response headers.

**Later status changes.** Cache diagnostics became generally available in version 1.9.0 (2026-09-28), and the Organization API endpoints did so in 1.10.0 (2026-09-30).